**Troubleshooting: curl reaches the LLM gateway, but Claude Code asks for a login**

*Symptom.* A curl test against your organization's LLM gateway (the proxy between Claude Code and the model provider) succeeds, yet Claude Code prompts you to log in.

*Background.* Authentication in Claude Code can come from OAuth login, from the `apiKeyHelper` setting, or from credential variables such as `ANTHROPIC_AUTH_TOKEN` and `ANTHROPIC_API_KEY`. A working curl command does not give the CLI any of these.

*Cause.* The CLI has no credential of its own. In an interactive session, an `env` block in a project's `.claude/settings.json` or `.claude/settings.local.json` applies only after the first-run wizard and the trust prompt.

*Fix.* Put `ANTHROPIC_AUTH_TOKEN` where Claude Code reads it before first-run setup: a shell export, the `env` block in `~/.claude/settings.json`, or managed settings. If the gateway reads the `x-api-key` header, add the `apiKeyHelper` setting to `~/.claude/settings.json` or managed settings instead.

*A nearby case.* `ANTHROPIC_API_KEY` can be set and still be ignored with no prompt. In interactive sessions the key needs a one-time approval, and a key that you declined earlier is skipped without asking again. Enable it in `/config` with `Use custom API key`.

*What stays on the gateway side.* A valid credential covers only the client's part of the connection. The gateway has its own obligation: it must pass along certain headers and fields that Claude Code includes in its requests. Run `/status` to confirm that an `Anthropic base URL` line and a gateway credential line appear, then send a prompt. A normal reply without an error shows that the gateway connection works.